**Q: C2259 says `IAuthServiceEvent::onNotificationServiceStatus` is abstract. Fix?**

Add the missing method to your listener in both files. The Zoom plugin's Windows Meeting SDK guide says to declare it in the header with `override` and define it in the .cpp file, placing each inside an `#if defined(WIN32)` block. The method is Windows-only, but it must be implemented on Windows, and C2259 ("cannot instantiate abstract class") is the result of omitting it. An empty body is fine if you don't need the callback.

```cpp
// In .h file
#if defined(WIN32)
void onNotificationServiceStatus(SDKNotificationServiceStatus status, SDKNotificationServiceError error) override;
#endif

// In .cpp file
#if defined(WIN32)
void AuthServiceEventListener::onNotificationServiceStatus(SDKNotificationServiceStatus status, SDKNotificationServiceError error) {
    // Empty implementation is fine if you don't need this
}
#endif
```